**The session says `requires_action`, but I'm sure we've spent the whole budget. Should I still approve this tool call? Multiagent setup on Claude Managed Agents.**

Handle it the way you normally would. In a multiagent session, threads share one budget but pause independently, so one thread can be at `budget_reached` while another is waiting on a tool ask. A pending tool ask outranks the cap in what the session reports, which is why you see `requires_action` at the session level. Your reply, such as `user.tool_confirmation` or `user.custom_tool_result`, is a settle event, and the budget doesn't block those. Answering won't lift the cap, however: work paused at the budget resumes only after you change or remove the budget.